# Design Note: What Goes on the Agent and What Goes on the Session

Claude Managed Agents (beta header `anthropic-beta: managed-agents-2026-04-01`) splits configuration over raw HTTP between two resources. An agent is created with `POST https://api.anthropic.com/v1/agents`. A session is created with `POST /v1/sessions` and must refer to an agent that already exists.

**The agent holds instructions and capabilities.** The system prompt is a plain string in the top-level `system` field, a sibling of `name`, `model` and `tools`. The `tools` array accepts mixed entries: the built-in `agent_toolset_20260401` toolset and developer-defined `custom` tools can sit side by side. They state permissions differently. The toolset nests its policy under `default_config.permission_policy` and switches members such as `web_fetch` and `web_search` through `configs`, whereas a custom tool has `permission_policy` on its own object. A session can override `model`, `system` or `tools` for that session only, with the `agent_with_overrides` form of `agent`.

```json
{
  "name": "Code Reviewer",
  "model": "claude-opus-5-6",
  "system": "You are a senior code reviewer. Be thorough and constructive.",
  "tools": [
    {
      "type": "agent_toolset_20260401",
      "default_config": { "permission_policy": { "type": "auto" } },
      "configs": [
        { "name": "web_fetch", "enabled": false },
        { "name": "web_search", "enabled": false }
      ]
    }
  ]
}
```

**The session holds the repository and the spend cap.** A GitHub repository is mounted through the session's `resources` array at session creation, not at agent creation. The budget, a hard list-priced cap in USD only, is create-only: it can be added when the session is created and at no later time.

```json
{
  "agent": { "type": "agent", "id": "agent_abc123", "version": 1 },
  "environment_id": "env_abc123",
  "async_tools": { "type": "enabled" },
  "resources": [
    {
      "type": "github_repository",
      "url": "https://github.com/owner/repo",
      "mount_path": "/workspace/repo",
      "authorization_token": "ghp_...",
      "checkout": { "type": "branch", "name": "feature-branch" }
    }
  ],
  "budget": {
    "type": "limit",
    "max_list_cost": { "amount": "2500", "currency": "USD" }
  }
}
```

The `amount` counts cents, so this session is capped at $25.00.